**When does Anthropic actually fetch the access token for a `wag` credential? I assumed it happened when I created the credential.**

It happens later. With workload authorization grants, a beta feature of Claude Managed Agents, Anthropic requests the access token the first time a call needs one. Creating the `wag` credential doesn't contact the MCP server.

After that first request, two situations trigger a new token: the current token is near expiry, or the MCP server returns a 401. To get a token, Anthropic signs a grant, a short-lived JSON Web Token that identifies the agent and your organization, and exchanges it at the server's authorization server. You have no token or secret to create, store, or rotate.